While browsing the code libraries that came with Zoom's video toolkit, a junior engineer on a museum's virtual-tour app spots many names that seem unconnected to video sessions. She wonders whether she should build on some of them.

The partner-built Zoom plugin for Claude gives a warning about this in its macOS Video SDK versioning reference, among the items it lists as contradictions or drift to watch: "Large framework bundles may include unrelated symbols; keep your surface area minimal." Symbols are the named items, such as functions and classes, that a framework contains. Surface area is how much of the SDK an app touches.

A name appearing in the bundle may therefore have nothing to do with her task. Following the reference, she limits her app to the parts of the Zoom Video SDK for macOS that the tour feature needs and leaves the unrelated symbols unused.